**Dropping echo requests on every sandbox node, at every boot**

Each node that hosts self-hosted Claude Managed Agents sandboxes needs a fix if one sandbox pod replies to another's ping, and the node must reapply that fix whenever it boots. Begin with `ip link`. It shows the prefix of the pod interfaces, which goes where `veth` stands below. If they list a `master` (`cni0` on k3s), write that name instead of `veth+`. The fix is one `iptables` rule and one `ip6tables` rule:

```bash
iptables -w -t mangle -I PREROUTING 1 -i veth+ -p icmp --icmp-type echo-request -j DROP
ip6tables -w -t mangle -I PREROUTING 1 -i veth+ -p ipv6-icmp --icmpv6-type echo-request -j DROP
```

A repeated ping should report `100% packet loss`.